**Troubleshooting: a file reached Claude and the security server got no file frame**

*Applies to file checks, the beta Inference hooks feature for Claude Enterprise organizations. A file frame is the request Anthropic sends your AI security server about a file uploaded on claude.ai.*

**Was the file over your size limit?** Oversized files never produce a file frame. The default is refusal, but Anthropic lets such a file through without refusing it in three situations: shadow mode, an upload outside the rollout percentage, and the **Allow with no check** setting.

**Was it plain text or code?** The Claude app can read these files itself and send the text along with the message, which is its usual behavior in the unified Claude experience. That text skips the file check, as do pasted text and voice text, and it can be stored before your server replies. The app might upload a copy too, but denying the copy might leave the text unaffected. Only a prompt check can see this text, so verify that **Check prompts and tool calls** is on. With long text, a prompt check might receive part of it or nothing.

**Which product was the member using?** Outside chats and projects, uploads aren't checked, or aren't always checked. The list is Claude Code, Cowork, cloud sessions (a chat that continues as a cloud session counts), the new version of projects, the Files API, Claude Tag and Claude in Chrome.

**Did the member upload it on claude.ai at all?** Other routes aren't reliably checked: files Claude fetches or sends through a connector, files it moves from a linked computer, text synced from a connected source like Google Drive, meeting content, and files from Slack, Microsoft Teams, Discord or email.